**Q:** Is everything in the enterprise risk assessment for Agent Skills rated High, or is there a lower tier?

**A:** Two indicators sit at Medium. One is filesystem access scope: paths outside the Skill directory, broad glob patterns (wildcards that match many files), and path traversal with `../`. The concern is that the Skill might access data it wasn't meant to reach. The other is tool calls, meaning instructions that direct Claude to use bash, file operations, or other tools. For those, the reviewer should check which operations are actually performed. A Medium rating still means you evaluate the indicator before approving the Skill for deployment.